Both `Model not found` and `Deployment not found` can appear on Claude in Microsoft Foundry for reasons other than a wrong deployment name. One is that nobody has deployed the model yet, so there is nothing for the request to reach. Another is regional: the model or the deployment may not be available in your Azure region. After confirming the name in `model` (`Model` in the C# and Go SDKs), check these two conditions.